A 400 error reading `Invalid claude_gen_file_id format`, or a chat export with files absent, can trace back to a bug that lasted until December 11, 2026. IDs with the `claude_file_` prefix were refused even though they came from the `generated_files` array of a chat message. All IDs in that array are now accepted by the endpoints that had the bug: the generated-file download and metadata endpoints of the Compliance API.